A web developer at a ticketing company has been handed a campaign API key and told to let site visitors start a chat or a video session and move between them. She needs the sequence of steps.

The partner-built Zoom plugin for Claude, in Anthropic's knowledge-work-plugins repository, describes a Campaign Mode pattern for Zoom Contact Center with five steps. First, fetch campaigns with the campaign API key. Second, pick a channel from `translatedCampaignChannels`. Third, create the channel item with this setting:

```
useCampaignMode=true
```

Fourth, launch the service UI. Fifth, release conflicting channel services when switching channels.

Chat and Video are two of the four channels in the plugin's architecture, beside ZVA and Scheduled Callback. Because her visitors can move between channels, the fifth step applies to her directly: on a switch, her code releases any channel service that conflicts.